Before a supplier runs the balance of a job, it can be required to submit a full dimensional report on the first production part; this is first article inspection. Mill certs that trace back to the heat or lot are what material certification demands. A signed statement of conformance shipped with each lot is the certificate of conformance. All three obligations appear as quality clauses, meaning requirements for being allowed to ship a part, in the clause list of the supplier-quote-request skill from the Claude for Manufacturing plugin.